**Q: A colleague added a larger Claude model to our latency shortlist. That seems backwards to me, since big models are slow. What am I missing?**

Your intuition describes the individual call. A smaller Claude model usually has a shorter time to first token (TTFT, the wait before the first token arrives) and a higher output speed. A task can span several turns, though, and a more capable model sometimes finishes in fewer of them.

That's why a latency shortlist should draw from the current Claude lineup both above and below the model you use now. Compare the candidates in seconds per completed task on your eval. The larger model costs money, so count what it adds per task against your cost limit.